**The `tool_choice` parameter**

`tool_choice` in the beta Messages API sets how the model uses the tools provided in a request. The model can use a specific tool, use any available tool, decide by itself or not use tools at all. With `{"type": "auto"}`, the model automatically decides whether to use tools. That option also accepts `disable_parallel_tool_use`, an optional boolean that defaults to `false`; when it is `true`, the model outputs at most one tool use.

```json
"tool_choice": {"type": "auto", "disable_parallel_tool_use": true}
```